The MCP Enterprise Interest Group does not propose auth protocol changes for the Model Context Protocol. It gathers enterprise auth requirements, including identity provider (IdP) integration, On-Behalf-Of (OBO) token exchange flows and Rich Authorization Requests (RAR), and provides them as input to the specification work of the Authorization IG (Interest Group). Direct overlap with that specification work is out of scope for the Enterprise group.